**How to lower a Claude API agent's cost one lever at a time**

This procedure suits an agent on the Claude API whose answers are good enough but whose bill is too high.

1. **Record a baseline.** Run the agent on your own tasks and compute its cost per task. Claude is priced per token, so look up your model's current rates at platform.claude.com/docs/en/about-claude/pricing, the Pricing page that covers every Claude model.
2. **Turn on prompt caching.** Caching makes repeated context cheaper with no loss of quality. No other free win (a lever that cuts spend without touching quality) is as large, and it applies whatever model or workload you have. The price of a cache read differs by model, so use your model's figure.
3. **Trim tokens the task does not need.** Like caching, this costs nothing in quality.
4. **Lower the effort level.** Effort lets you give up some intelligence for lower latency and cost while staying on the model you already run. Since this step is a tradeoff, check task quality along with cost.
5. **Measure again after each change**, so that each saving can be traced to one lever.

Anthropic publishes a runnable version of this one-lever-at-a-time approach. The cookbook "cost optimization on the Claude API", at platform.claude.com/cookbook/cost-optimization-cost-optimization, is a notebook that starts from a working agent, applies the cost levers singly, and reports cost per task after every step.